A materials company's chemists keep asking Tom, an Owner of the company's Claude organization, for research tools that can analyze their experiments. The organization has zero data retention (ZDR) for Claude Code.

Claude Science (beta) fits. With ZDR it can't run in chat, so Tom sets it up for Cowork on members' own computers:

1. Tom checks that Cowork is on, selects **Set up** in **Organization settings > Claude Science**, and turns on **Members' computers**.
2. Each chemist adds **Claude Science** from **Plugins** or **Customize** in the sidebar, unless Tom installed it for them.
3. Each chemist starts a Cowork task in the Claude desktop app, version 19.28495.1 or later.

Cowork sessions are not covered by ZDR. This setup isn't available if the organization also has HIPAA compliance enabled or uses a customer-managed encryption key for only some workspaces.